**How do I validate a release branch of our public plugin marketplace repo instead of the default branch?**

Pass `ref` to `validate_repository` in the Claude Enterprise Plugins API. The JSON body has two fields. `repository_url` is required and is the `https://` URL of a public repository on github.com. `ref` is optional and takes a branch name or a full 40-character commit SHA. If you omit `ref` or send `null`, validation uses the branch that a synchronization would read, which is usually the repository's default branch.

With the Python SDK:

```python
client = anthropic.Anthropic()

report = client.organization.plugin_marketplaces.validate_repository(
    repository_url="https://github.com/example-org/claude-plugins",
    ref="release-candidate",
)
print(f"total_plugin_count: {report.total_plugin_count}")
```